Yuki, who runs accounting at a software firm, has an hour booked to adapt Claude's Finance plugin to her team and doesn't know what to bring.

Customizing a plugin, which is a role's skills and connectors in one package, works from three inputs:

- **Your tools.** Naming the systems the team uses wires the plugin to the right connectors.
- **How your team works.** These are the defaults and standards a new teammate would need: what things are called, what counts as done, and when something gets escalated.
- **Reference documents.** These are examples of finished work, such as last quarter's close package, a brand guide, a redline that landed, or a memo template.

Claude reads the reference documents and writes the relevant patterns into the plugin's skills, so future output matches the team's formats. For Yuki, the close package and memo template are the ones to gather.